Checking how many tokens an organization has used on Claude so far today calls for hourly or per-minute buckets. A bucket is reported only once it is over, which means a daily (`1d`) width ends at the most recent UTC midnight. Expect a delay of roughly 30 minutes as well. The call is the Admin API's legacy `GET /v1/organizations/usage_report/messages`, with `bucket_width` set to `1m` or `1h`.